The `type` field of a download entry in the Claude API's browser use tool (`browser_toolset_20260801`) takes one of three values: `download_started`, `download_completed` or `download_failed`. The last one covers canceled downloads as well as failed ones. Three types exist because downloads run asynchronously and can continue after the call that began them has returned. Every entry, whatever its type, goes in the `state_changes` array of a `browser_state` block and includes `download_id` and `url`. The application assigns `download_id`, for example `"dl-1"`, and repeats it so that events on different results are matched to the same file.